Late on a Friday, a channel director is asked by his finance lead how partner commissions look and which new partners are still being onboarded. He would rather ask the question in plain words than click through reports. The EULER plugin in the Claude marketplace is aimed at this kind of request. According to its listing, EULER provides "instant actions and answers on deals, commissions, onboarding, and partner performance, no dashboard required." The listing names four areas, deals, commissions, onboarding and partner performance, and it promises both actions and answers, so the claim covers doing things as well as looking them up. That description is EULER's own. The director adds EULER to Claude from its marketplace page and puts his commission and onboarding questions to Claude.